Priya runs the website for a small tutoring business and has one afternoon to see whether a Zoom meeting can open from her web page at all. She would rather not study every setting first. She wants the shortest route to a participant actually joining.

The Zoom plugin for Claude, kept under `partner-built/zoom-plugin` in the `anthropics/knowledge-work-plugins` repository, has an example for this case. Its Meeting SDK web skill includes the Client View (Basic) example at `skills/meeting-sdk/web/examples/client-view-basic.md`. Client View is the option that gives the classic Zoom Web Client look. The example describes itself as a minimal "get it to join" shape, intended as the smallest possible starting point before more configuration is layered in.

Priya can begin there. When she needs the full integration and the config knobs, the example sends her to `../client-view/SKILL.md`.